**What's actually filled in inside each choice?**

*I maintain a parser for chat completion responses, and it touches nearly everything under `choices`. Before I route it at Claude through the OpenAI SDK, which parts carry data and which are dead?*

Five fields under `choices[]` are fully supported by the Claude API's OpenAI SDK compatibility layer (Anthropic's adapter that accepts OpenAI SDK calls): `finish_reason`, `index`, `message.role`, `message.content` and `message.tool_calls`. Your parser can keep reading the reply text, the role, any tool calls and the finish reason from the usual places.

Two are always empty: `choices[].message.refusal` and `choices[].message.audio`. A branch that waits for a value in either one will never be taken on a Claude response. Remember too that the array holds a single choice, so the parser has only one message to handle per call.